`analytics.cost.list` and `spend_limits.effective.list` are the two Python SDK calls, both under `client.beta.organization`, that find Claude Enterprise members before a spend cap blocks them. The first returns month-to-date spend per member from the Usage and Cost Analytics API. The second reads caps from the Spend Limits API for the top spenders, sent in batches of IDs.

```python
client = anthropic.Anthropic()

cost_rows = client.beta.organization.analytics.cost.list(
    starting_at="2026-06-01T00:00:00Z",
    actor_types=["user_actor"],
    group_by=["actor"],
    limit=1000,
)

effective_limits = client.beta.organization.spend_limits.effective.list(
    user_ids=["user_01AbCdEfGh", "user_01JkLmNoPq"], limit=100
)
```